The `overview` element of `BUILD_PLAN_TEMPLATE.md`, in the archived anthropics/riv2025-long-horizon-coding-agent-demo repository, asks the author of a build plan for 3-5 paragraphs. They should say what the application does and whom it is for, and describe the key user workflows and the value proposition. They should also state the high-level architecture choice (monorepo vs separate repos, monolith vs microservices) and explain how the frontend and backend communicate, for example through a REST API via an env var or through GraphQL.